**I assumed a plugin's bundled MCP server can only be set up through `/plugin` → Configure. Still true?**

Not since Claude Code 2.1.285. That release added the form `<server>.<key>=<value>` to `claude plugin install --config`. With it, the settings belonging to a bundled `.mcpb` MCP server can be given at install time, and the server starts without a visit to `/plugin` → Configure.

The same version also added a command for plugin options:

```bash
claude plugin configure <plugin>
claude plugin configure <plugin> --values-stdin
```

The first form shows the plugin's options and which of them are unset. The second saves new values that it reads from stdin.